During every project call, an account manager at a staffing agency types notes by hand and then writes up follow-up tasks afterward. About half of her calls include clients. Her agency is on a Claude Enterprise plan, and since her member role is "Custom," the custom roles assigned to her groups control what she can use.

"Claude Meetings (beta)" lets members with the role add Claude to their meetings to take notes, create artifacts, and delegate tasks. The client calls fall under a second, separate capability, "Meetings with external guests," which lets members add Claude to meetings with external guests. An Owner can go to Organization settings > Roles, edit her role, and turn on both. Claude Meetings is in beta, and a feature disabled at the organization level can't be granted by any custom role.